Datadog and Splunk are the partner destinations for Claude OpenTelemetry traces whose descriptions extend from observability to security. Datadog offers AI-powered observability and security. Splunk is for observing, evaluating and securing agents. Both accept the OpenTelemetry Protocol (OTLP), the condition for receiving traces from the Claude API and the Anthropic SDK, where a trace is the full record of one request through a system.